**`Anthropic.MessageParam` works with type aliases, not `extends` (TypeScript SDK v1, Claude API)**

`Anthropic.MessageParam` is `UserMessageParam | AssistantMessageParam | SystemMessageParam` in `@anthropic-ai/sdk` v1 (API version `2026-10-21`), where earlier versions defined it as one interface. TypeScript doesn't let an interface extend a union or a class implement one, so such declarations must be rewritten. A type alias can add a field like `id`:

```typescript
type StoredMessage = Anthropic.MessageParam & { id: string };
```

The other option is to name the type of a single role, for instance `UserMessageParam`.